The `docket-watcher` README, which documents a docket-monitoring Claude Managed Agent template in Anthropic's anthropics/claude-for-legal repository, recommends a weekly run for most matters. It recommends a daily run in three cases: a matter with a hearing inside 14 days, a matter in any `trial` or late-`discovery` posture, and any matter marked `risk: critical`. Setting this schedule is one of the adaptation steps left to the deploying team.